**addListener: registering the delegate in Zoom Video SDK Windows apps**

`addListener` is the method that registers a delegate with the Zoom Video SDK on Windows. The delegate is the object whose methods receive the SDK's callbacks. The Zoom plugin's Video SDK Windows samples reference gives a firm ordering rule for it, "Always register before joining", so the `addListener` call comes first and `joinSession` comes second:

```cpp
sdk->addListener(new MyDelegate());
sdk->joinSession(context);
```

Here `MyDelegate` is the app's own delegate class and `context` is the session join configuration.